**Subagents and workflows in Claude Managed Agents sessions: a comparison**

The beta Sessions API for Claude Managed Agents describes two multiagent abilities with types of nearly the same shape. `BetaManagedAgentsSessionMultiagentSubagents` answers whether the agent can spawn session threads. `BetaManagedAgentsSessionMultiagentWorkflows` answers whether the agent can start workflow runs. Each type is a choice between an enabled object and a disabled object, and a `type` field tells them apart.

| | Subagents | Workflows |
|---|---|---|
| Ability | Spawning session threads | Starting workflow runs |
| Enabled object (`type: "enabled"`) | `BetaManagedAgentsSessionMultiagentSubagentsEnabled` | `BetaManagedAgentsSessionMultiagentWorkflowsEnabled` |
| Disabled object (`type: "disabled"`) | `BetaManagedAgentsMultiagentSubagentsDisabled` | `BetaManagedAgentsMultiagentWorkflowsDisabled` |
| `inline_agents` says | Whether the agent can define inline agents when it spawns threads | Whether a run's plan can define inline agents |
| `predefined_agents` holds | Saved agents that the agent can spawn as threads | Saved agents that a run's plan can use |

Two kinds of agent appear in both enabled objects. Inline agents are not saved. Predefined agents are saved, and `predefined_agents` carries their full `agent` definitions as an array of `BetaManagedAgentsSessionThreadAgent`. The `inline_agents` field has the same type in both cases, `BetaManagedAgentsMultiagentInlineAgents`.

The difference lies in who uses these agents. Under subagents, the agent itself defines or picks the agents that it spawns as session threads. Under workflows, the plan of a workflow run defines inline agents or draws on the saved ones.

The names follow a pattern that is easy to mistype: both enabled objects include the word `Session`, and neither disabled object does. A disabled object lists only its `type`:

```json
{ "type": "disabled" }
```